**Our agent needs a tool that queries an inventory database reachable only from our network. How do I wire that into a self-hosted Claude Managed Agents worker?**

Drop one level below `EnvironmentWorker`. That SDK class handles polling, dispatch and tool execution for a self-hosted environment, and by default it runs the built-in toolset. Adding or replacing tools takes three steps:

1. Create an `AgentToolContext(workdir=, client=, session_id=)`; call it `env`.
2. Build the tools from it with `beta_agent_toolset(env)` in Python or `betaAgentToolset(env)` in TypeScript.
3. Pass the resulting tools to the lower-level `tool_runner()`.

Supply `client` and `session_id` so that the context also downloads the agent's skills. The `ant` CLI worker is no help here, because its toolset is fixed. If you later set `auto` or `always_ask` on the custom tool, upgrade the SDK that serves it first.